Reading two Anthropic posts about multi-agent systems back to back, a graduate student notices that the setup where one agent checks another's work seems to have two names, and she wants to cite it correctly. The two names refer to the same pattern. Anthropic's earlier post introduced it as the "verification subagent" pattern. The April 10, 2026 article "Multi-agent coordination patterns: Five approaches and when to use them" calls it generator-verifier instead: a generator produces output and a verifier accepts it or rejects it with feedback. Anthropic adopted the broader framing because the generator need not be an orchestrator, meaning a lead agent that plans work and delegates it to subagents. In the same article Anthropic describes generator-verifier as the simplest multi-agent pattern and among the most deployed.